An engineer maintaining a kiosk app for a fitness studio fires off several video calls in quick succession and gets an 8 back. Elsewhere in the logs she finds a 9, a 10 and a 100, and she wants to know which of them her own code can solve.

In the Zoom Video SDK for Windows, these are `ZoomVideoSDKErrors` codes, listed in the Zoom plugin's troubleshooting guide in Anthropic's knowledge-work-plugins repository. Code 8 is Call_Too_Frequently: the API was called too often, and adding `Sleep(200)` between calls fixes it. Code 9 is No_Impl, meaning the feature is not implemented; the guide offers no solution for that one. Code 10 is Dont_Support_Feature, an unsupported feature, and the advice is to check the SDK version. Code 100 is Unknown, for which the guide says to check the logs.